Observing logs from an astronomy club are cleaned up by a Python script that calls Claude from a laptop at a dark-sky site. Any failure ends in a long traceback, and members cannot tell a typo in the settings from a lost hotspot.

The Anthropic Python SDK raises a distinct exception class for each case, caught from specific to general:

```python
try:
    msg = client.messages.create(...)
except anthropic.NotFoundError as e:       # 404
    ...
except anthropic.RateLimitError as e:      # 429
    ...
except anthropic.APIStatusError as e:      # any other non-2xx response
    print(e.status_code, e.message)
except anthropic.APIConnectionError as e:  # network failure
    ...
```

`NotFoundError` covers mistakes such as a bad model ID. `RateLimitError` calls for backing off and retrying, unless a monthly spend cap caused the 429. `APIStatusError` reports the status and message of other failed responses. `APIConnectionError` means the network failed before any response arrived, which is the hotspot case.